A mobile developer at a community theatre's ticketing project notices that the stage manager keeps borrowing his laptop. She types questions into his test script, asking Claude for rehearsal schedule ideas and poster slogans, and he has started sketching a little web page with a text box so that she can do it without him.

He doesn't need to build that page. People who want to chat with Claude can go to claude.ai, so the stage manager can open https://claude.ai and type her questions there.

The developer resources serve a different purpose. The Claude API is for integrating Claude into an application such as the ticketing app, and the Claude Console at platform.claude.com is for crafting and testing prompts in the browser. He keeps those for the product work and sends the stage manager the claude.ai link.